**When Zoom's guides and TypeDoc disagree about webview calls**

A developer comparing Zoom's official guides with the TypeDoc definitions (v0.16.36) will find an extra argument in the guide examples for `drawWebView` and `clearWebView`, such as `{ webviewId: "xxx" }`. TypeDoc omits it from `drawWebView` and gives `clearWebView()` no parameters at all. The Layers API reference in the partner-built Zoom plugin (Anthropic's knowledge-work-plugins repository) reasons that, with just one webview per app, it may be a leftover. Its advice, if unsure, is to omit `webviewId`.